`GenerateZoomAppDeeplink` and `generateAppDeeplink` are two similarly named operations in the Zoom Marketplace API, and both use POST. The Zoom plugin's reference in Anthropic's knowledge-work-plugins repository files the first under the App tag, where it generates a Zoom App deeplink. The second generates an app deeplink and is the only operation in the group tagged Apps.

```
POST /marketplace/apps/{appId}/deeplink   GenerateZoomAppDeeplink
POST /zoomapp/deeplink                    generateAppDeeplink
```